**What hitting the budget does to open runs**

Reaching the budget of a Claude Managed Agents session (beta) doesn't end its dynamic workflow runs, the multi-thread jobs the agent has started. All of them pause and remain open. If you then interrupt the session, the runs are still open afterward, and no repeat idle event reports on runs that have already paused. The pause is announced at the budget itself, to each run that wasn't idle beforehand, with `workflow_run.status_idle`.